**Starting Claude Code with `--model` on Google Cloud's Agent Platform**

Launching Claude Code on a specific Sonnet or Opus version, for example through the `--model` flag, has two effects on Google Cloud's Agent Platform (formerly Vertex AI). The matching alias, `sonnet` or `opus`, is pinned to that version for the session, and the startup check for the default your model replaces is skipped. An alias you had already pinned stays on its own version.

```bash
claude --model claude-opus-4-8
```

A value that is itself an alias, such as `opus`, creates no pin, and neither does a model ID that Claude Code doesn't recognize.